"No extra cost" and "No drop" are the two default restrictions when `/claude-api latency-optimize` speeds up a Claude application. The first holds total cost per task at or below today's figure. The second concerns quality: a change is kept only if it scores at least as well as today's setup on the project's eval (its quality evaluation), with allowance for normal run-to-run noise.